`CLAUDE_CODE_OVERLOADED_RETRY_MAX_DELAY_MS` is the ceiling on the backoff between Claude Code's retries of a request that the API rejects with a `529` overloaded error. It defaults to 32000 milliseconds, and raising it lets later retries keep spreading apart. Give whole milliseconds from 32000 to 300000 in plain digits, because any other value is treated as unset. The variable requires Claude Code v2.1.296 or later, and values above 64000 require v2.1.323 or later.

```bash
export CLAUDE_CODE_OVERLOADED_RETRY_MAX_DELAY_MS="64000"
claude
```